# A tour of the three admin sites behind the Compliance API

Compliance API setup is split across three Anthropic websites, and each task has one correct site.

**claude.ai.** Claude Enterprise organizations work on the API settings page, `claude.ai/admin-settings/api-access`, reached through **API** under **Organization settings**. The primary owner enables the Compliance API here, provided the parent organization is not enrolled in Centralized Management. Primary owners and organization owners also create Compliance Access Keys on this page, and a key made here covers one organization.

**admin.claude.com.** Enrollment of the parent organization in Centralized Management moves enablement to this site: a parent organization owner turns the Compliance API on from its API keys page. It is also the exception to the one-organization default for new Compliance Access Keys. Because a key's access is fixed when the key is created, settle which organizations it must cover before you pick a site.

**platform.claude.com (Claude Console).** A standalone Claude Console organization on the Claude API does all of its setup here. An organization admin turns on the **Compliance API** toggle at `platform.claude.com/data-controls/compliance`, the change applies at once, and the admin then creates a new Admin API key on the Admin keys page. That key works with the Admin API, but within the Compliance API it reaches only the Activity Feed and Safety Cases. To use it for Safety Cases, create it while the Safety Cases API is available.

Two things cannot be found in Claude Console. Compliance Access Keys are not created there. A Claude Enterprise parent organization, the one that centralizes identity, SSO and SCIM for the tenant, is not listed there either, and it carries no workloads, Claude API keys or Admin API keys.